**Workload already has an identity provider. Retiring its legacy Claude workspace key. Mint a service account key instead?**

Skip the new key and use Workload Identity Federation. For a workload with an identity provider, that is the replacement for a legacy workspace key on Claude Platform, and the reason is that it needs no long-lived key.

A service account key is a Developer API key, meaning a secret that you create in the Claude Console and send with each request. Keys like that suit tools that need one and servers where no identity provider is available. Your workload has a provider, so it falls outside the second case. Save personal and service account keys for code that has no identity provider and doesn't run on your own computer.